# Timeline of a Session in the Cloudflare Worker Sandbox Demo

This sequence follows one webhook delivery through the Cloudflare Worker variant of the self-hosted sandbox demos in anthropics/claude-quickstarts. A work item is an entry in the self-hosted environment's queue, and a runner is the code that executes a session's tools.

1. **The request arrives.** The Worker in `src/index.ts` accepts only POST and caps the body at 1 MiB. It then checks the signature.

2. **Repeat deliveries are recognized where possible.** The Worker deduplicates on the event ID in the isolate's memory, keeping "handled" and "in flight" as separate states. A retry that Cloudflare serves from another isolate escapes this check, so it is best effort. Nothing relies on it: the server claims a work item atomically, and a session's runner is get-or-create.

3. **The queue is drained.** The Worker polls and acks until the queue is empty, up to a maximum of 25 items. Any work item with the wrong environment or a wrongly shaped ID is skipped.

4. **The runner starts.** Each session has one Durable Object, `SandboxRunner` in `src/runner.ts`. It runs the SDK's `toolRunner()` detached, using `ctx.waitUntil`.

5. **The lease is kept alive.** While tools run, `SandboxRunner` sends heartbeats for the lease in parallel.

6. **The session goes idle.** The demo keeps the SDK's default idle policy. A `session.status_idle` event with `stop_reason: end_turn` starts a 60-second clock, and any other event resets it.

7. **The runner exits.** After the 60 seconds pass, the runner exits, and `SandboxRunner` force-stops the work item on its way out.